**Q: In the Zoom Meeting SDK, once I set the resolution to 720p at init, I'm done, aren't I? The container shouldn't matter after that.**

The container still matters. The HD Video Resolution guide in the partner-built Zoom plugin (Anthropic's knowledge-work-plugins repository) passes `videoResolution: '720p'`, or `'1080p'`, to `ZoomMtg.init`. It also sets up a responsive container:

```html
<div id="zoom-container" style="width: 100%; max-width: 1280px; aspect-ratio: 16/9;">
  <!-- SDK renders here -->
</div>
```

The guide then measures that element with `getBoundingClientRect()` and warns that video will be downscaled if the width is under 1280 or the height is under 720:

```javascript
const container = document.getElementById('zoom-container');
const rect = container.getBoundingClientRect();

if (rect.width < 1280 || rect.height < 720) {
  console.warn('Container too small for 720p - video will be downscaled');
}
```